**Q: prefix_diff.py output format?**

You get one result per pair of consecutive Claude API requests: `MATCH` or `MISMATCH`. The script tests whether content you already sent changed, which matters on models with preserved thinking (Claude Fable 5.1, Claude Mythos 5.1 and others), where a thinking block's signature must match the conversation that produced it. A `MISMATCH` carries a verdict worded in the same vocabulary the API uses, for example:

```text
kind=system_changed; pattern=system_rerendered; sections=system; changed_validated=system.0
```

That example verdict describes a change in the `system` section, with the script guessing that the system prompt was re-rendered between the two requests.